A firm that sells firmware auditing to makers of smart door locks is about to sign a multi-year support agreement. The auditing tool runs on Claude Mythos 5, and the customer wants to know how long that model is promised to stay around. The account engineer has only a guess.

The promise in question is called a retirement commitment, and Claude Platform publishes these for all Claude models on the "Model deprecations" page (https://platform.claude.com/docs/en/about-claude/model-deprecations), next to each model's lifecycle status. Claude Mythos 5 is covered there along with the rest. Released June 9, 2026, it has a retirement of "Not sooner than June 9, 2027," which sets an earliest date without naming a fixed shutdown day. The engineer can quote that wording in the agreement and note that Claude Mythos 5.2 is the current Mythos model, with a migration guide from Claude Mythos 5.